Claude Fable 5.1 accepts computer use in two forms. The newer form is the `computer_toolset_20260801` toolset. The older form is the `computer_20251124` tool, which requires the `computer-use-2025-11-24` beta header. Claude Fable 5.2 and Claude Mythos 5.2 reject the older form with a 400 error on every platform except Amazon Bedrock. Any integration built on `computer_20251124` must move to the toolset before it can run on those two models anywhere other than Bedrock.